**MacOS-MCP: native macOS integration**

MacOS-MCP, an open-source MCP server listed in the Claude marketplace, names "Native macOS Integration" as its first key feature. Under this feature, the server interacts with three kinds of things on a Mac: applications, windows and UI elements. It reaches them through two parts of the operating system, the macOS Accessibility API and the Quartz event system.